**My prompt has "--bg" in it. Will Claude Code treat that as a second flag and mangle my task?**

No. In Claude Code, `--bg` (long form `--background`) starts a session that goes straight to the background, but a prompt that merely mentions either spelling is delivered exactly as you typed it. This command starts one background session, and the second `--bg` is ordinary text inside its prompt:

```bash
claude --bg "find out why --bg sessions are slow to start on this machine"
```

Replies behave the same way. If a background session asks you something and you send it the reply `--bg`, the session receives `--bg` as typed. Keep the real flag first on the command line, because Claude Code decides whether a whole argument is the flag by its position.